**"I'm the Organization Admin, so isn't CMEK already available to me?"**

Not on the role alone. Being an Organization Admin lets you attach a customer-managed key (CMEK), the encryption key you keep in AWS KMS, Google Cloud KMS, or Azure Key Vault. Separately, your organization as a whole has to be given access to the feature on Claude Platform, and that comes through Enterprise Frontier Safeguards (EFS) or Enterprise Data Controls.

If you're going with EFS, which is in beta, follow the "Get access" section of the guide for setting up EFS on Claude Platform. If you aren't using EFS, ask your Anthropic account team for CMEK access. Applying for Enterprise Data Controls is also an option.